**Q: How should a deploy pipeline handle a new system prompt when thousands of Claude API conversations are still open?**

Version it per conversation. For a conversation in flight, a new `system` prompt or `tools` list is an edit, even if the change merely moves content out of them. Store the `system` and `tools` bytes each conversation began with, keep sending exactly those to it, and give the new bytes to new conversations only.

When the harness can't do that, expect two consequences. Each open conversation takes one cold prompt-cache miss. And where the preserved-thinking check is enforced (it ties each thinking block to the conversation that produced it), those conversations are rejected until their thinking blocks are dropped, which is an opt-in that needs a beta header.